**We set up conditional access in our identity vendor's console last week. Security posture in claude.ai still hasn't picked it up for `oauth_conditional_access`. How long does the sync take?**

There is no sync to wait for. `oauth_conditional_access` is a manual control, meaning that a person supplies its result. Security posture treats a control as manual when Anthropic cannot read the setting, and a setting that lives in another vendor's console is an example of that.

To give it a result, someone who can attest records an attestation on the Security posture page, which is a statement of how your organization stands on the control. Since yours is in place, the matching value is Completed (`completed`), which makes the result `passed`. With no attestation in effect, a manual control's result is `not_attested`.